Build engineer Daniel wants an image built today and one built next month to contain the same Claude Code release. He assumed the `:1.0` tag in `ghcr.io/anthropics/devcontainer-features/claude-code:1.0` locked the version, but that tag pins only the install script. The Claude Code Dev Container Feature always installs the latest release, and Claude Code auto-updates inside the container by default.

For reproducible builds, he stops using the feature and installs a specific version from his Dockerfile, replacing `X.Y.Z` with the release he wants:

```dockerfile
RUN npm install -g @anthropic-ai/claude-code@X.Y.Z
```

He also turns off auto-updating in `devcontainer.json`, so the pinned version does not update itself after install:

```json
"containerEnv": {
  "DISABLE_AUTOUPDATER": "1"
}
```